**Q: Which Google Cloud pieces did BrainLogic use for Zapia, and how did a small team keep up as usage grew?**

BrainLogic used Google Cloud services such as Cloud Run and Cloud Firestore to develop and scale Zapia, its Claude-based AI assistant for Latin American consumers. According to Anthropic's case study, Google Cloud's integrated observability and monitoring tools helped the lean engineering team maintain high performance as usage scaled rapidly. Running Claude on the same cloud also helped. Juan Olloniego, BrainLogic's Head of Engineering, said, "Having Claude on Google Cloud makes it faster to call other APIs and services."